**Q: Why does `edit` get refused under `/mnt/memory/style-guide/` when I never configured `readOnlyRoots` in my TypeScript worker? This is self-hosted Claude Managed Agents.**

Check how the store was attached to the session. When a memory store is attached with `access: "read_only"`, `EnvironmentWorker` puts the store's directory into `readOnlyRoots` itself (`read_only_roots` in Python, `ReadOnlyRoots` in Go). That `AgentToolContext` option names the directories under which `write` and `edit` refuse paths, so the refusal is expected even though you set nothing.

Keep the limit of this protection in mind. It is a guardrail for the file tools, it is not a sandbox, and it places no constraint on `bash`. Managed Agents is in beta on the Claude API and Claude Platform on AWS, under the `managed-agents-2026-04-01` header.